Shop owners on a small e-commerce platform wanted to say "make my footer mention free returns" and have their theme template change. The developer knew Claude offered built-in file editing but was unsure what to put in the request, and had pencilled in a name of his own, `theme_editor`.

The feature is the text editor tool, and it is handed to Claude through the Messages API as one entry of the `tools` array. The entry carries the tool's name, `str_replace_based_edit_tool`, and a versioned type, such as `text_editor_20250728`. In the Python SDK he passes this to `client.messages.create`:

```python
tools=[
    {
        "type": "text_editor_20250728",
        "name": "str_replace_based_edit_tool",
    }
]
```

Claude's requests come back as `tool_use` content blocks bearing that same name, and his server applies them to the template files.